An insurer's investment committee has set a target share of the portfolio for private capital, and a portfolio strategist must propose how much to commit to new funds so that the allocation gets there and stays there.

That task belongs to `chronograph-commitment-pacing-planner`, part of the Chronograph LP plugin in the Claude marketplace, which serves limited partners (LPs), the investors in private funds. It plans forward fund commitments with two goals: reaching a target private capital allocation and then holding it. The plan draws on Chronograph portfolio data and a cashflow-projection model.

The strategist picks this component because her question looks ahead to commitments not yet made. An agent of the same name, described as a commitment pacing agent, is also included in Chronograph LP.